How can a C# application get shallower reasoning for easy prompts and deeper reasoning for hard ones from Claude Sonnet 5.6? Two familiar approaches fail with a 400: capping thinking with a token budget, and disabling thinking entirely. Claude Opus 5.6 and Claude Opus 5.5 reject both in the same way, because thinking is always on for all three. The control that works in the Anthropic C# SDK is the effort level, which is set with `OutputConfig.Effort` and can be raised or lowered per request.